The brand-review skill in the marketing plugin of Anthropic's knowledge-work-plugins repository rates each issue at one of three severity levels. High means the issue contradicts brand voice, contains compliance risk, or significantly undermines messaging. Medium means it is inconsistent with guidelines but not damaging. Low means it is a minor style or preference issue.